When one agent should do the whole job but would benefit from another model's judgment while planning an approach or reviewing the finished work, Claude Managed Agents lets the session's primary thread ask for guidance in the middle of a turn. No other thread can make that request, and the charge follows the rates of the model being consulted. That model is called the advisor. It is part of the multiagent orchestration beta and is not offered on Amazon Bedrock.